**Worked example: swapping one workspace for another on a telemetry destination**

An administrator using the Claude API's organization endpoints wants a telemetry destination's workspace list to hold a new workspace in place of an old one. The add and remove endpoints each act on one workspace, so the swap takes two changes, with a read before them to see what is there.

*Step 1: read the list.* The administrator calls List Telemetry Destination Workspaces, filling in the destination's identifier for `{destination_id}`. The workspaces come back ordered with the newest entry first.

```
GET /v1/organizations/telemetry_destinations/{destination_id}/workspaces
```

*Step 2: add the new workspace.* Add a Telemetry Destination Workspace places one workspace on the destination's list. Here `{workspace_id}` is the identifier of the workspace that is joining.

```
POST /v1/organizations/telemetry_destinations/{destination_id}/workspaces/{workspace_id}
```

*Step 3: take off the old workspace.* Remove a Telemetry Destination Workspace drops one workspace from the destination's list. This time `{workspace_id}` is the identifier of the workspace that is leaving.

```
DELETE /v1/organizations/telemetry_destinations/{destination_id}/workspaces/{workspace_id}
```

Steps 2 and 3 share a path template. What separates them is the HTTP method, `POST` for adding and `DELETE` for removing, along with the workspace identifier that the administrator supplies in each case. Repeating the `GET` request from step 1 shows the destination's workspace list again, still ordered from the newest entry.